A co-working chain adds a site every few months, and its developer is writing a tool that fetches the network addresses approved for Claude Enterprise, appends the new site's address, and saves the result. From habit, she asks for a read permission and a write permission.

One is enough here. For the Admin API IP allowlist endpoints, which are in beta, the Enterprise Admin API key scope `write:ip_allowlist` both reads and replaces the organization's IP allowlist. It is the exception: other write and delete scopes don't cover read endpoints. Since the scope replaces the allowlist, reading the current entries first lets the tool carry them into the new list.

For the status page that merely displays the addresses, `read:ip_allowlist` gives read-only access. She should ask the primary owner for either key, as organization owners can select only Compliance API scopes.